**Staying on a 4-series model while adding MCP servers**

An agent built on a Claude 4-series model can connect to Model Context Protocol (MCP) servers when its ID is among six supported ones. For Sonnet the ID is `claude-sonnet-4-6`, and for Haiku it is `claude-haiku-4-5-20251001`. Opus offers four choices: `claude-opus-4-5-20251101`, `claude-opus-4-6`, `claude-opus-4-7`, and `claude-opus-4-8`. These make up the 4-series part of the supported model list for the MCP connector, a beta feature of Claude Managed Agents.